**Everything from the off period is lost, including Access Transparency, right?**

*I've always understood that nothing gets logged while Anthropic's Compliance API is disabled. So I told my team that our Access Transparency events from that stretch are gone too. Was I correct?*

Not for those events. In an organization enrolled in Access Transparency, the events keep being recorded while the Compliance API is off. What you lose during that time is the ability to read them. After the Compliance API is turned back on, the Activity Feed (`GET /v1/compliance/activities`) returns them.

Your understanding does hold for other data. Ordinary Activity Feed events and, for Claude Enterprise organizations, local session transcript content aren't captured while the API is off, and they can't be recovered afterward.